**A tool that takes a pull request number, defined in its own file**

To offer a Claude API agent a tool whose input is a pull request number, add one line to the agent's frontmatter in `agents/`:

```yaml
tools:
  - ./tools/*.json
```

Then write the definition as JSON:

```json
{"type": "custom", "name": "get_ci_status", "description": "Get the CI status of a pull request", "input_schema": {"type": "object", "properties": {"pull_request": {"type": "integer"}}, "required": ["pull_request"]}}
```

When `ant apply` (`ant` CLI 1.30.0 or later) runs, the wildcard matches the file and the tool is inserted into the list. For that relative path to find it, save the file as `agents/tools/get_ci_status.json`.